The first item in a response's `content` array may be thinking or may be the answer. With adaptive thinking on the Claude API, Claude Opus 5.6 (`claude-opus-5-6`) can return `thinking` blocks ahead of `text` blocks, or skip thinking and return no `thinking` block. Parsing that handles both cases ignores position and checks each block's `type`. In Python, given a `response` from `client.messages.create`:

```python
for block in response.content:
    match block.type:
        case "text":
            print(block.text)
        case "thinking":
            print(block.thinking)
```